The `${…}` placeholders in the CloudFormation template for Enterprise Frontier Safeguards (beta) customer-owned storage on Amazon S3 mark where your own values go when you build with your own tooling; the partition value is `aws`. Download the template by selecting **CloudFormation** at the **Create in AWS** step of the Claude Console's **Connect storage** dialog. Then select **Your own tooling** and write down the external ID and the role ARNs. Copy all of the template's settings, because **Test setup** compares parts of your setup against it.